FastMCP, one of the most popular Python SDKs for the Model Context Protocol (MCP), worked around the rule that tool output had to be an object, according to SEP-2106 (created 2026-01-06, Final). A `_WrappedResult` dataclass wrapped non-object returns, and a custom `x-fastmcp-wrap-result` extension enabled client-side unwrapping. Both the SDK and the client needed matching wrap/unwrap logic. FastMCP also acknowledged the limit in an explicit error:

```python
raise ValueError(
    f"Output schemas must represent object types due to MCP spec limitations."
)
```